**Surely the tax-season-organizer skill computes estimated tax on the profit I've earned so far, since that's the real number?**

It uses the projected number instead. In this skill from Anthropic's Small Business plugin, the tax math runs on annualized net profit, which is year-to-date net profit projected across the full year. The reason is that self-employment (SE) tax, the income tax bracket and the Social Security wage base all apply to a full year of income. Claude is told to compute SE tax and federal income tax on annualized net, then divide the resulting annual liability across quarters. The year-to-date figure still appears in the output, labeled separately from the projection.